"No exception was raised, so the branch passed," reasoned the release script at a game studio. The branch name had a typo, and nothing had been checked at all.

The script uses `validate_repository` in the Claude Enterprise Plugins API, which reports what a synchronization of a public GitHub marketplace repository would do. A well-formed `ref` naming a branch that the repository lacks is not an HTTP error. The request succeeds with `valid: false`, and `manifest_error` says the branch was not found. The `400` response is for a malformed `ref`: one that is empty, runs past 255 characters, contains `..`, or uses anything besides ASCII letters, digits, `.`, `_`, `-`, `+`, and `/`. The Python script should read the report:

```python
import anthropic

client = anthropic.Anthropic()

report = client.organization.plugin_marketplaces.validate_repository(
    repository_url="https://github.com/example-org/claude-plugins",
    ref="release-candidate",
)
if not report.valid:
    print(report.manifest_error)
```